The key for the `default` environment of self-hosted Claude Managed Agents on Kubernetes ends up in the sandboxes' namespace, `cma`, although the server itself installs into `cma-server`. It is written to the Secret `cma-environment` when you run `helm install cma-server kubernetes/server/chart --namespace cma-server -f cma-server-values.yaml --wait`. To see the result, run `kubectl -n cma-server logs job/cma-server-environment-default`, which outputs one line starting with `filled Secret cma/cma-environment`.